`sandbox_egress_restricted` is an error code that Validate Plugin Marketplace Archive returns with HTTP status 403. A client finds it in the response body as the value of `error.details.error_code`. The method, `POST /v1/organizations/plugin_marketplaces/validate_archive`, reports whether an uploaded `.zip` of a plugin marketplace would synchronize into claude.ai, and its other specific code is `unsupported_charset` (HTTP 400). The Plugins API that contains it is for Claude Enterprise organizations only, not Claude Platform (Claude Console) organizations or ones with HIPAA readiness enabled.